**We have a repository and a couple of channels that nobody on my team ever gets around to looking at. Could Claude keep an eye on them for us? We're on Claude Tag.**

That is continuous monitoring, one type of routine in Claude Tag. A routine is recurring work that you describe once and that Claude then carries out without a new mention. For monitoring, you tell Claude which channel or repository to watch and which specific changes matter. When Claude finds one, it posts an alert or a summary in the channel that the routine belongs to. This lets Claude keep watch over the channels and tools that no one on the team has time to check. A routine runs with the tools connected to its channel.